**Q: Claude amended a commit without trouble earlier today, and now auto mode in Claude Code refuses `git commit --amend`. Why the inconsistency?**

The outcome depends on the commit at HEAD. The classifier model that reviews actions in auto mode blocks `git commit --amend` by default in two cases:

1. The HEAD commit wasn't created in the current session.
2. From Claude Code v2.1.198, the HEAD commit has already been pushed.

So check whether you've started a new session since that commit was made, or whether it has been pushed.

A message-only reword isn't blocked. That means `--amend -m` with nothing newly staged, on a commit that Claude created during this session:

```bash
git commit --amend -m "Fix typo in commit message"
```